**Q: An older service of ours builds its Claude API requests by hand in Python, and migrating it to the Anthropic SDK isn't happening this quarter. Can its API spans still join our OpenTelemetry traces?**

They can. When you use raw HTTP or some other client, you make the link yourself by injecting the active span's trace context into the request headers. Trace context is the information that identifies the current trace and span, and it travels in a header called `traceparent`. OpenTelemetry's `TraceContextTextMapPropagator` adds that header for whichever span is active:

```python
from opentelemetry.trace.propagation.tracecontext import TraceContextTextMapPropagator

TraceContextTextMapPropagator().inject(headers)
```

`headers` is the dict you send with the request. Call `inject` while your own span is active, then send the request with those headers.